**Q: Prompt writing in the Claude Academy Vertex AI course: what's covered?**

The course "Claude with Google Cloud's Vertex AI" on Claude Academy gives this topic its own section, "Prompt engineering techniques". An introductory lesson titled "Prompt engineering" opens it, and four technique lessons follow:

- Being clear and direct
- Being specific
- Structure with XML tags
- Providing examples

A quiz on prompt engineering techniques closes the section. In the course order, it is the third section, placed after "Prompt evaluation" and before "Tool use with Claude", so you meet evaluation first and the writing techniques second.